**I'm solo in-house at one company. I assume matter workspaces in the Commercial Counsel plugin are aimed at firms with several clients rather than at me?**

That's right. In the claude-for-legal Commercial Counsel plugin, the matter workspace command is marked for multi-client private practice only:

```
/commercial-legal:matter-workspace
```

A matter workspace isolates one client or matter so that context does not leak across them. The command manages these workspaces through five options: new, list, switch, close and none. A practice serving several clients uses them to create workspaces, list them, move between them and close them.